**Updating Claude Desktop on 3P on Linux behind a proxy**

A systems administrator at an animation studio manages Linux workstations. He added the proxy to `/etc/claude-desktop/managed-settings.json`, and Claude Desktop on 3P works, but new app versions never download:

```json
{
  "egressProxyUrl": "http://proxy.example.com:8080"
}
```

That key, honored in Claude Desktop 1.44121.1 or later, routes the app's traffic and gives the proxy to the Claude Code engine that runs sessions. It isn't what routes updates on Linux. There, the app update check and download follow the package manager's own proxy configuration.

He leaves the file as it is and configures the proxy in the package manager that the studio uses. The arrangement differs on macOS and Windows, where updates follow both the app's proxy and the OS proxy settings.